A page from world-weather.info was the search hit shown in Anthropic's streamed Claude Messages API example about New York weather on Claude Opus 5.6. Its name came in `title` and its address in `url`, both readable. The `encrypted_content` field held an encoded string instead of plain text, and `page_age` was `null`, so code reading that field should allow for a null value. Each object with these four fields sits in a `web_search_tool_result` block and has the type `web_search_result`.